A sales operations manager added click-to-dial links to the team's contact list. Some representatives click and a call starts, while others click and nothing happens. He asks a developer to find the pattern.

Such links are URI launches, where a scheme at the start of the link opens the client. The Zoom Plugin, a partner-built Claude plugin in the anthropics/knowledge-work-plugins repository, lists checks for inconsistent launches in its Zoom Phone troubleshooting guide. The client must be installed and signed in, platform caveats must be handled, and the scheme must be valid. The guide names four valid schemes:

```
callto:
tel:
zoomphonecall://
zoomphonesms://
```

The developer can compare each link against that list, then ask the affected representatives whether the client is installed and signed in. Platform matters too: according to the guide, the docs explicitly note no `zoomphonecall`/`tel` support on Android due to system limitations.